Nested folders for session inputs need no setup step in Claude Managed Agents (beta). A developer who wants an upload to sit in a subfolder supplies an absolute path on the file resource, and the platform creates the parent directories under `/mnt/session/uploads/`. A developer who supplies nothing finds the upload at `/mnt/session/uploads/<file_id>`. The optional field that decides between these outcomes is `mount_path`. The TypeScript entry below yields `/mnt/session/uploads/inputs/q3/data.csv`.

```ts
{ type: "file", file_id: file.id, mount_path: "/inputs/q3/data.csv" }
```